**How fast retention deletes, and what doesn't stop it**

At two o'clock, Kwame typed 30 where he meant 300 while setting how long his game studio keeps Claude's idle Slack conversations. His instinct is to switch Claude off in Slack until he sorts it out.

That wouldn't help. With the Enterprise plan's **Retention period for Claude Tag sessions** setting, turning Claude Tag off doesn't stop deletion. Deleting can start within an hour of saving and take up to 30 additional days, and it includes sessions already inactive for longer than the period.

The fix is in the setting itself. Kwame goes to **Organization settings > Data and privacy**, finds the row in the **Data retention** section, and enters 300 or selects **Off** in the unit menu. He then clicks **Apply changes** and **Confirm changes**. Sessions that were already deleted can't be recovered.